`/review <pr>` is a Claude Code slash command that takes a pull request to review. Version 2.1.186 changed it to use the same review engine as `/code-review medium`. From that release, the two commands shown here share one engine:

```
/review <pr>
/code-review medium
```